**Comparison: a hand-written Entra request or the Azure Identity library**

Before an Azure Kubernetes Service (AKS) pod with Entra Workload Identity can call the Claude API, it needs an access token from Microsoft Entra ID. There are two ways to get it.

**Writing the request yourself.** POST form data to `https://login.microsoftonline.com/<AZURE_TENANT_ID>/oauth2/v2.0/token` with five fields, then read `access_token` from the JSON response:

| Field | Value |
|---|---|
| `client_id` | `AZURE_CLIENT_ID` |
| `grant_type` | `client_credentials` |
| `scope` | `api://<APP_ID>/.default` |
| `client_assertion_type` | `urn:ietf:params:oauth:client-assertion-type:jwt-bearer` |
| `client_assertion` | Contents of the file at `AZURE_FEDERATED_TOKEN_FILE` |

**Letting the library do it.** A workload that already uses the Azure Identity client library can ask `DefaultAzureCredential` for a token with the scope `api://<APP_ID>/.default`. The library picks up `AZURE_FEDERATED_TOKEN_FILE`, `AZURE_CLIENT_ID`, and `AZURE_TENANT_ID` from the environment and performs the Entra exchange itself.

**What stays the same.** The scope always contains `<APP_ID>`, the client ID of the app registration representing the Claude API audience, which makes Entra address the token to that audience. `AZURE_CLIENT_ID` is a different value: the managed identity's client ID, injected by the webhook to say who is calling. Do not put one in place of the other.

Both routes also end at the same place. The Entra token is handed to the Anthropic SDK through `identity_token_provider` in Python, or the matching option in another language, such as `identityTokenProvider` in TypeScript. The SDK then trades it at `POST /v1/oauth/token` and runs the refresh loop. Where the option accepts a token provider, the SDK invokes it again on every refresh.